**`claude_env` in Claude Code Action: deprecated in v1.0**

`claude_env` was the Claude Code Action v0.x input for environment variables, written as one `NAME: value` line each:

```yaml
- uses: anthropics/claude-code-action@beta
  with:
    claude_env: |
      NODE_ENV: test
      CI: true
```

Version 1.0 deprecates it. The variables move to the `settings` input, which takes JSON, and they sit inside an object named `env`. The two lines above become `{ "env": { "NODE_ENV": "test", "CI": "true" } }`, where both values are written as quoted JSON strings.